The Microsoft 365 connector lets Claude Desktop read an agency's Outlook, OneDrive, SharePoint, and Teams content. Despite the similar name, it is a separate feature from Claude for Microsoft 365, the Office add-in (in early access in Claude for Government) that opens Claude in a pane beside an Excel, Word, or PowerPoint file. The connector has its own setup, apart from the deployment of the add-in.